Legacy ZDR stands for legacy zero data retention. Claude Fable 5.2 and Claude Mythos 5.2, which require 30-day data retention, aren't available under a Legacy ZDR arrangement unless Anthropic expressly authorizes it. An organization that has such an arrangement and wants to use either model should contact its Anthropic account team or configure retention for individual workspaces.